**Q: Could someone show me a curl command for updating a Claude API service account? I saw one using `$ANTHROPIC_API_KEY`, so I guess my Admin API key goes there?**

This is the pattern for the Claude API's Update Service Account endpoint:

```bash
curl https://api.anthropic.com/v1/organizations/service_accounts/$SERVICE_ACCOUNT_ID \
    -H 'Content-Type: application/json' \
    -H 'anthropic-version: 2026-10-21' \
    -H "Authorization: Bearer $ANTHROPIC_API_KEY" \
    -d '{}'
```

Despite the variable's name, the bearer token has to be an OAuth access token with the `org:admin` scope, obtained from `ant auth login --scope org:admin` or a workload identity federation rule. Admin API keys are not accepted. Set `$SERVICE_ACCOUNT_ID` to the account's ID, and put your changes to `description` or `organization_role` in the JSON body in place of `{}`, since omitted fields stay unchanged.